**Detecting an incomplete session deletion**

Deleting a session does not always remove its whole folder. Since version 0.3.319, the Claude Agent SDK for TypeScript reports a partial deletion by rejecting the call, so an app that handles the rejection knows the folder was not fully removed. The rejection comes from `deleteSession()`, and the error to look for is `ENOTEMPTY`.